The Zoom Meeting SDK for web exposes a different API depending on how it is distributed, according to the `build-zoom-meeting-sdk-app` skill in the Zoom plugin of anthropics/knowledge-work-plugins. The CDN build, `zoom-meeting-{ver}.min.js`, provides the global `ZoomMtg`, renders the full-page Client View and uses callbacks. The npm package, `@zoom/meetingsdk`, provides `ZoomMtgEmbedded`, renders the embeddable Component View and uses promises.